**Reading token counts and stop information from a stream**

In a streamed beta Messages API response, one event type delivers running token totals, so a client should replace its stored values and not add them together. The cumulative fields are `output_tokens`, `input_tokens`, `cache_read_input_tokens` and `cache_creation_input_tokens` under `usage`. That event also has `context_management`, possibly `input_transformations`, and a `delta` object containing `stop_reason`, `stop_sequence`, `stop_details` and `container`. It is `message_delta`. The `BetaMessage` object comes in the `message` field of `message_start`.

```python
if event["type"] == "message_start":
    message = event["message"]
elif event["type"] == "message_delta":
    latest_usage = event["usage"]  # overwrite, do not sum
```